# Troubleshooting: Agent Proxy checks and rollouts on Kubernetes

These entries cover Claude Code's self-hosted Agent Proxy, which carries traffic for self-hosted runners and their sessions, when it runs as a Kubernetes Deployment.

## A check passed right after I changed the Deployment. Can I trust it?

Not if the rollout was still in progress. Old pods can keep serving until it finishes, each with the settings, secrets file, and request hook it had before, and a check can pass by landing on one of them. From a shell with access to the cluster, wait for the rollout:

```bash
kubectl --context '<context>' -n agent-proxy rollout status deployment/agent-proxy
```

Swap in your own context, and change `agent-proxy` where your namespace or Deployment has a different name. After the success message, repeat the check once `kubectl get pods` shows no pod as `Terminating`.

## The rollout command never reports success

When the rollout keeps waiting, the reason is in the log of the pod that is holding it up. Read that log. A refused key is one cause it can show.

## A pod shows `CrashLoopBackOff`

The step is the same: read the log of the pod with that status to learn why, such as a key that was refused.

## The key is placed and the pod started. What is left to verify?

Three checks follow the placement of the key:

* The log of the pod's first start carries license and beta notices, which you should read.
* The Agent Proxy's health checks need a run.
* So do the listener checks for starting and checking the proxy.

Setup isn't finished until your runners are pointed at the proxy.